Deciding whether, where, and how AI has a place in a creative practice calls for a way to analyze the work first. Two tools serve that purpose, the Production Lens and the Creative Value Lens, and both are applied from an intentional starting assumption of no AI use. This approach is the central stance of Claude Academy's "AI Fluency for creative work".